A university's platform administrator, Sofia, runs a shared gateway in front of a Model Context Protocol (MCP) server that every student uses. All students see the same tools, and she would like the gateway to answer from one stored copy instead of forwarding each request.

In the MCP specification (version 2026-07-28), the server allows this by setting `cacheScope` to `"public"`. That value means the response contains no user-specific data, so any client, shared gateway or caching proxy may store it and serve it to any user. It suits lists of tools, prompts and resource templates when they are identical for all users. A `"public"` response may be shared across different access tokens even when it came from an authenticated endpoint, so a list filtered per user belongs under `"private"` instead.

```json
{ "ttlMs": 300000, "cacheScope": "public" }
```